**Do I have to push usage limits, model access and our banner text to every laptop running Claude Desktop? We're on Claude for Government.**

No. The device needs the bootstrap address, the setting that tells Claude Desktop where to reach Claude for Government. With that setting in place, everything else that governs the app is controlled on the tenant and organization configuration pages in the Claude for Government portal. That covers which products and features are available, model access, connectors, usage limits and a banner message. Claude for Government delivers those settings to each user when the user signs in, so you manage them in the portal instead of building them into each device's setup.